Holding a wait call means leaving Claude's call to the `wait` tool unanswered for a while. Anthropic's example Python async tool loop for the Claude Messages API does this when `wait` is the only tool called and a call is running, that is, its latest result has `status: "running"`. The hold lasts until a running call finishes or the time limit passes. The loop then answers the wait call and puts the late results in the same message. With no call running, it replies to `wait` immediately.